# The `stream` parameter in the Claude Messages API

`stream` is an optional boolean in the Claude Messages API that controls whether the response is streamed incrementally using server-sent events. When it is `true`, SDKs return a raw event stream. In the TypeScript, Python and Ruby SDKs, the recommended way to stream is `messages.stream()`, which sets `stream` for you and accumulates the events into the final message.

```json
"stream": true
```